**Pull request: simplify our operations helpers built on `ant`**

*Context.* The helpers wrap `ant`, the Anthropic CLI for the Claude API, for a team that runs agents in a self-hosted environment. This change has five parts.

**1. Beta header handling is deleted.** The wrappers passed `--beta` on every call. Agents, sessions, environments, deployments, vaults and memory stores are beta resources reached through the `beta:` prefix, and `ant` supplies the matching `anthropic-beta` header for them. `--beta <header>` is meant for overriding that choice, which we never intended to do. The calls now look like this:

```sh
ant beta:agents retrieve --agent-id agent_01...
ant beta:sessions:events list --session-id session_01... --format jsonl
```

**2. Work queue aliases map to the native commands.** A self-hosted environment's work queue is driven and monitored through two groups: `ant beta:worker` (`poll`, `run`) and `ant beta:environments:work` (`stats`, `stop`). Each alias now calls one of those four directly.

**3. The host is a parameter.** Helpers accept an optional host and forward it as `--base-url`, the global flag that replaces the API host for the command.

**4. The agent summary path is corrected.** The old GJSON path, the JSON query given to `--transform`, was written as though it received the full page of results. On list endpoints `ant` runs the path once for every item, and only `--format raw` makes it operate on the page as a whole. We want per-agent output, so the path now names agent fields:

```sh
ant beta:agents list --transform '{id,name,model}' --format jsonl
```

**5. The "watch" helper shows events promptly.** It wraps a `stream` command for a person at a terminal. To display events as they arrive, it now passes `--format yaml` and no longer passes `-r` (`--raw-output`).